To get an intake sheet whose columns match accounting policy, and not a table of generic contract metadata, tell Claude Cowork precisely which fields to pull. For ASC 606 revenue recognition the five are performance obligations, standalone selling price, contract term, billing schedule and variable consideration. Ask for them from every executed contract, and ask Claude to flag contracts that don't fit a standard pattern so they can be reviewed ahead of booking. Those instructions together form the contract to ledger extraction prompt.